**Our laptops don't have git installed, so I figured an internal plugin marketplace for Claude Desktop is off the table. Right?**

No, git is avoidable. Claude Desktop v1.32352.0 (2026-08-17) added the value `url` to `allowedPluginMarketplaces[].source`, in beta at the time. A `url` marketplace is a hosted `marketplace.json` manifest whose plugins are zip archives. The app fetches it over HTTPS, with no git on the device.

To use it, set `source` to `url` and put the manifest's address in the `url` field. The fields `repo`, `ref` and `path` do not apply to this source type.

If the entry's `installationPreference` is `auto_install` or `required`, you must also supply `manifestSha256`, the SHA-256 of the exact manifest. Release v1.40609.0 (2026-08-27) later removed the Beta label from `allowedPluginMarketplaces`.